`/risk-assessment` is a skill included in the Operations plugin for Claude Cowork. Its purpose is to identify, assess, and mitigate operational risks. It sits in the plugin alongside `/vendor-review`, which is focused on evaluating a vendor through cost analysis, risk assessment, and a recommendation. The Operations plugin as a whole covers vendor management, process documentation, change management, capacity planning, and compliance tracking.